# Setting up a TypeScript project for Claude Managed Agents

Claude Managed Agents is reached from TypeScript through the Anthropic SDK, which is a single package:

```bash
npm install @anthropic-ai/sdk
```

Import the default export and construct a client.

```typescript
import Anthropic from "@anthropic-ai/sdk";

const client = new Anthropic();
```

With no arguments, the constructor finds credentials in the environment. It can use `ANTHROPIC_API_KEY`, `ANTHROPIC_AUTH_TOKEN`, or a profile created by `ant auth login`. Prefer this for local development so that no key is hardcoded. The alternative, `new Anthropic({ apiKey: "your-api-key" })`, is meant only for cases where you must inject a specific key.

Managed Agents methods sit in the beta namespace of the client. The three that a first project needs are `client.beta.environments.create`, `client.beta.agents.create` and `client.beta.sessions.create`.

Next, create an environment, the resource that a session later refers to through `environment_id`:

```typescript
const environment = await client.beta.environments.create({
  name: "my-dev-env",
  config: {
    type: "cloud",
    networking: { type: "limited", allow_package_managers: true, allow_mcp_servers: true },
  },
});
console.log(environment.id); // env_...
```

The `config` selects a `cloud` environment whose networking is `limited`, with package managers and MCP servers allowed. The ID that comes back begins with `env_`.

This in-code call suits projects that must provision programmatically. Otherwise, the recommended route is to describe environments and agents in version-controlled files and sync them with the CLI command `ant apply`. The CLI then handles creating and updating those resources, and your TypeScript code only starts sessions with stored IDs.